**Q: Same email on Claude and on the Console. So it's one account now?**

No. A Claude account (free, Pro, Max, Team, or Enterprise) and a Claude Console account (the one for Claude API access) operate independently, and using an identical email address for both does not change that. You hold two accounts that happen to have an address in common. There is one deliberate connection to know about: Claude Max and Team plans include monthly credits for the Claude API, and you claim those credits by linking a Claude Console organization to your plan.